**Q: I'm new to the Slack plugin in Anthropic's knowledge-work-plugins repo. Is there something in it that tracks down where people talked about a particular subject?**

Yes, the `find-discussions` command does that. It belongs to the partner-built Slack plugin in Anthropic's knowledge-work-plugins GitHub repository, and its file is `partner-built/slack/commands/find-discussions.md`. The file's front matter describes the job in one line:

```
---
description: Find discussions about a specific topic across Slack channels
---
```

The command takes the subject to look for from `$ARGUMENTS`. Its instructions open with "Given the topic provided in $ARGUMENTS:" and then list six steps for searching, reading threads and presenting what turns up. The search is across Slack channels rather than within a single one.